An operations engineer, Dele, sees a gateway's CPU climb and stay there after it connects to an unfamiliar third-party MCP server. The server's tool schema nests alternatives inside alternatives many layers deep, and the validator never seems to finish.

The Model Context Protocol (MCP) specification 2026-07-28 addresses this risk. JSON Schema's composition keywords (`anyOf`, `oneOf`, `allOf`, and `if`/`then`/`else`), along with `$defs`, make schemas expressive but can be expensive to validate. A malicious schema can use them as a Denial-of-Service vector against the validator.

MCP implementations should therefore apply reasonable bounds. The specification names three examples: a maximum schema depth, a cap on the total number of subschemas, and a time budget for each validation. Dele's team adds such limits to the gateway's validator, choosing values that fit their workload.